Cost data, the names of other customers, supplier identity and internal process detail belong in the internal 8D report and must be kept out of the customer's copy. One thing is never stripped: a recurrence, since deleting it would misrepresent rather than redact. The removals are shown as a diff that a person reviews instead of being filtered out silently, and no customer-facing material goes out before that review. This checkpoint after step 7 is Gate 2 of Claude for Manufacturing's `inspection-to-capa` skill.